# How to Set Up Zoom QSS Monitoring

These steps follow the QSS monitoring use case in the partner-built Zoom plugin for Claude. QSS stands for Quality of Service Subscription, Zoom's source of meeting-quality telemetry.

**Check the prerequisites.** You need a Zoom account at the Business or Enterprise level, the QSS add-on subscription, and a configured webhook endpoint. An internal dashboard system is recommended rather than required.

**Know which plugin skills apply.** The use case names two as needed: `webhooks`, for receiving QSS events, and `zoom-rest-api`, for the QSS API endpoints.

**Step 1: Enable QSS.** Contact Zoom sales and have QSS added to your account.

**Step 2: Configure webhooks.** Open your app's Event Subscriptions and subscribe to the QSS events.

**Step 3: Handle events.** Process what arrives at your webhook endpoint. The plugin's JavaScript example looks like this:

```javascript
app.post('/webhook', (req, res) => {
  const { event, payload } = req.body;
  
  if (event.startsWith('qss.')) {
    // Process QSS data
    const { meeting_id, participant_id, metrics } = payload;
    
    // Send to your monitoring dashboard
    dashboard.ingest({
      meetingId: meeting_id,
      participantId: participant_id,
      bitrate: metrics.bitrate,
      latency: metrics.latency,
      jitter: metrics.jitter,
      packetLoss: metrics.packet_loss
    });
  }
  
  res.status(200).send();
});
```

The route takes `event` and `payload` out of `req.body` and acts only on event names that begin with `qss.`. For those, it pulls `meeting_id`, `participant_id` and `metrics` from the payload and forwards bitrate, latency, jitter and packet loss to the monitoring dashboard. It finishes by answering with `res.status(200).send()`.